How teams build production-grade agents was one subject Anthropic planned for its Tokyo developer event on 10 June 2026. The perspective comes both from companies that ship with the platform and from the engineers who are behind it. On the Code with Claude Tokyo page, this topic area is titled Claude Platform, next to Research and Claude Code.